A trademark lawyer typed two cases into her intake notes from memory of an older file. Both now appear in her draft letter, and she assumes they need no further checking because she supplied them.

The `/demand-draft` skill in Anthropic's litigation-legal plugin, from the claude-for-legal GitHub repository, takes the opposite view. Every `[CITE:___]` placeholder, which marks where legal authority belongs, is unverified until a human runs it through a citator. So is any citation pulled from the intake or from the seed doc, the house document used as a template.

Before sending, she checks each case, statute and regulation in a legal research tool: Westlaw, CourtListener, Trellis, Descrybe or her firm's platform. The check covers accuracy, good-law status and subsequent history. The skill's stated reason is that fabricated or misquoted citations in sent demand letters and filed documents have resulted in sanctions.